**My Wi-Fi drops now and then, and Claude Code seems to lose its cached MCP server info after a single hiccup. Can I make it more forgiving?**

Yes, raise `MCP_DISCOVERY_CACHE_STRIKES`, which requires Claude Code v2.1.238 or later. When Claude Code starts and an MCP discovery-cache entry is older than `MCP_DISCOVERY_CACHE_TTL_S` seconds, it refreshes the entry in the background. The strikes variable sets how many consecutive refreshes can fail before Claude Code discards the entry and connects the server at the next start instead.

The default is 1. On a connection that drops occasionally, a higher value keeps one failed refresh from discarding the entry:

```bash
export MCP_DISCOVERY_CACHE_STRIKES=3
claude
```